**Q: I call Claude on Amazon Bedrock with `InvokeModel`. What's the matching client in Anthropic's PHP library, and how do I build it?**

The `InvokeModel` API belongs to Amazon Bedrock's `bedrock-runtime`, and the Anthropic PHP SDK covers it with `Anthropic\Bedrock\Client`. Two static methods can create this client: `::fromEnvironment()` and `::withCredentials()`. The first one looks like this:

```php
$client = \Anthropic\Bedrock\Client::fromEnvironment();
```

The same namespace holds a second class, `Anthropic\Bedrock\MantleClient`. That one is for Amazon Bedrock through `bedrock-mantle` and is created with `new MantleClient(awsRegion: ...)`. Since your calls go through `InvokeModel` on `bedrock-runtime`, the plain `Anthropic\Bedrock\Client` is the class that matches.